`MerchantBackend` and `MerchantAgentConfig` are the two parts of the `merchant_agent` package that a deployment has to deal with itself. The package lives in `merchant-agent/core` of the GitHub repository anthropics/commerce-agents and supports the merchant agent, a Claude-based agent for back-office staff. A deployment implements `MerchantBackend`, which is defined in `backend.py`, and constructs a `MerchantAgentConfig`, which is defined in `config.py`. Everything else in the package is consumed as is.